**Substitution works for one of the vendor's hosts but not another. What should I check?**

*Their support says calls to the upload host carry a meaningless string where my key belongs.*

That string is the opaque placeholder that a Claude Managed Agents (beta) `environment_variable` credential leaves in the sandbox. When it reaches a third party literally, there are two possible causes:

1. The destination host is not covered by `allowed_hosts` in the credential's `networking`. Since only one host fails, start here.
2. The placeholder sits in a part of the request, header or body, that the credential's `injection_location` disables. The upload call may carry the key somewhere different.

In a disabled location the placeholder is neither substituted nor stripped, so the request goes out with the literal string.